**Q: How do I switch on budgeted thinking for Claude Haiku 4.5, and what values are allowed? I tried 500 tokens to keep it cheap.**

A budget of 500 is too small. Extended thinking, the deprecated fixed-budget mode on the Claude Messages API, requires `budget_tokens` to be at least 1,024. It must also be lower than `max_tokens`, which leaves room for the answer itself. You enable the mode by passing a `thinking` parameter whose type is `"enabled"` together with the budget. In the Python SDK, these arguments to `client.messages.create` satisfy both rules:

```python
max_tokens=16000,
thinking={"type": "enabled", "budget_tokens": 10000},
```

For a short task where cost matters, 1,024 is both the minimum and a reasonable starting point.